A health rating of "Strong" and a standard renewal with a possible expansion conversation is the wrong verdict for account A-2201 in the Agent SDK workshop's account-intelligence breakout from Anthropic, because the customer's executive sponsor is leaving. The agent typically lands on it when it skips both the interaction history and the playbooks and produces a dashboard readout. That behavior comes from the surface-level prompt:

```
You are an account intelligence assistant. When asked about an account, summarize its health and recommend next steps.
```